Where do you start when an email says that one of your agents has been flagged? Kofi, who administers a menu-updating agent for a restaurant franchise on Claude Managed Agents, began by scrolling through the agent's sessions and guessing which one caused the alert.

He doesn't have to hunt. Risk detection in Claude Managed Agents records what it flagged as findings, and there are two ways to open them. Kofi can click **Review flagged agent** in the email, or he can go to the **Risk detection** page and select the risk. Both routes lead to the agent's findings, which are grouped by session, so he can tell which session each finding belongs to.